**Q: Full digests for both images in Claude Enterprise MCP tunnel 3.0.0, please. Untruncated.**

**A:** Release 3.0.0, dated December 15, 2026, listed these two:

| Image | Version | Digest |
| --- | --- | --- |
| `tunnel-gateway` | `v1.0.0` | `sha256:c146ff0fe686494319ef97252d598165e0ae04f75ab0be15b1639bb4db176593` |
| `tunnel-client` | `v0.4.9` | `sha256:c2c8d7e0b49f5cd892d76e9912d87a7c543d929425637d7d2fa7a57d1444f94b` |

`tunnel-gateway` was the proxy image, which also ran the setup component, and `tunnel-client` was the tunnel client image. Both digests begin with the letter `c`, so take care when copying: `c146` starts the proxy's digest and `c2c8` starts the client's. The Helm chart `tunnel` `3.0.0` had a third, separate digest. On Docker Compose, these two values in the deployment directory's `.env` file identify the deployment as release 3.0.0.